**The .csv format and its three paths into the Claude API**

A .csv file is plain text that often holds a dataset, and the Claude API accepts it in three ways. Two of them have Claude read the rows as text: place the contents directly in the message, or upload the file to the Files API with `text/plain` stated explicitly as the content type. The third treats the file as data to analyze: upload it for the code execution tool and reference it in a `container_upload` content block.

```json
{
  "type": "container_upload",
  "file_id": "file_011CNha8iCJcU1wXNR6q4V8w"
}
```